A museum has forty thousand objects that need catalogue descriptions, and nobody needs them back the same minute. Its developer has started building a job queue with a results table. Batch processing on the Claude API (`/v1/messages/batches`) is the asynchronous route for this kind of bulk work.

Because the work is asynchronous, it requires storage, and batch data has a 29-day retention period. For that reason batch processing is not eligible for HIPAA readiness or for zero data retention (ZDR), whether Legacy ZDR or the beta Enterprise Frontier Safeguards (EFS) ZDR. There is also an availability catch: under EFS ZDR, or with Anthropic Human Review off, the Batch API refuses new batches for some organizations. Standard calls to `/v1/messages`, by contrast, are eligible for both ZDR and HIPAA readiness.